**We use async tools in Managed Agents. Once the session hits its budget, is the cost frozen?**

Not necessarily. In a Claude Managed Agents (beta) session with async tools, the platform checks the budget cap before each tool call as well as before each model request, and new calls don't run once the session has reached the cap. Work that is already open is the exception. It can keep adding to list cost (the session's total at public list rates) until it ends, and that includes a call you allow while the session is at the cap. Expect the figure to rise for as long as such work continues, and consider that cost before you approve a pending call.